### Testing whether your shell can reach the API host Claude Code uses

To find out whether `api.anthropic.com` is reachable after a Claude Code connection failure, send a request to it from the same shell. Windows PowerShell needs care here, because typing plain `curl` invokes the built-in `Invoke-WebRequest` alias. PowerShell users therefore spell out the executable name and run `curl.exe -I https://api.anthropic.com`. In other shells, the check is `curl -I https://api.anthropic.com`.